Git credentials are among the items that Claude Desktop doesn't copy to the remote machine of an SSH session, where Claude Code runs remotely. Desktop also connects with SSH agent forwarding off. As a result, commands that need a credential, such as `git push`, require one that's set up on the remote machine itself. Set up the credential there, then start a new session.